# Worked Example: Preparing a Request About a Claude Response

Marta asks Claude a question on the Claude Pro plan, one of Anthropic's consumer products. The answer mentions her name, an earlier job and a web address. She is concerned about this and decides to contact Anthropic.

**Background.** Names and work details are among the kinds of personal data that can appear incidentally in the material Anthropic gathers for training, along with contact information and biographical details. Anthropic is not seeking information about particular individuals when it collects that material.

**What she sends.** A message saying only "Claude mentioned me" would give Anthropic little to assess. Anthropic asks for as much relevant detail as a person can supply, so Marta assembles the following:

| Item | Marta's entry |
|---|---|
| Name | Her name |
| Email address | Her email address |
| Response | A screenshot showing her name and earlier job |
| Prompt | The question she typed |
| URLs | The web address the response referenced |

**How it is assessed.** Anthropic looks at the particular circumstances of Marta's request and considers it in line with local legal requirements.

**What the outcome can be.** A thorough request does not guarantee a specific result. Privacy rights are not absolute, and Anthropic may decline when it has a lawful reason to do so. One such reason is a public interest in the information staying available.

The same approach applies to Claude Free and Max, and to Claude Code used from accounts on these consumer plans. Claude for Work and the Anthropic API fall under separate guidance for commercial products.